**Python resume from a store fails with `Not logged in`**

A Python app on the Claude Agent SDK may hit `Not logged in` when it resumes a session from a `SessionStore`. For that run, `CLAUDE_CONFIG_DIR` points at a temporary directory that receives just two things from the real config directory: credentials and `.claude.json`. The user `settings.json` stays behind. Managed settings and project settings are unaffected, since Claude Code reads them from places that variable doesn't change. The setting whose location matters is `apiKeyHelper`: it fails in user settings and keeps working in managed or project settings.